**Q: I like Claude Code's spinner and don't want to replace it. Can a mod just tack a live number onto the end, after "Thinking"?**

Yes. Rewrite the spinner's `suffix` prop in a `ui.render` hook. A mod is a Claude Code plugin whose JavaScript or TypeScript hooks handle events, and this hook runs each time Claude Code draws the spinner:

```javascript
on('ui.render', { component: 'Spinner' }, async ($, e, next) => {
  return next({ ...e, props: { ...e.props, suffix: ' · tool calls: ' + calls + '…' } })
})
```

The hook copies the event `e`, sets `suffix`, and passes the copy to `next`, so Claude Code draws its usual spinner with your text after the word. Here `calls` is a counter the mod keeps, and at 2 the spinner reads `Thinking · tool calls: 2…`. Use Claude Code v2.1.287 or later.